`tunnel.connectTokenSecret` names the Secret that holds the connect token in the Helm values for a Claude Enterprise MCP tunnel. When you carry your values over to the replacement for a compromised tunnel, point it at the new token's Secret. Update `tunnel.id` and `tunnel.domain` to the new tunnel's ID and domain in the same pass, after the Owner creates that tunnel and ahead of the install. Values from a tunnel whose banner said "This is a beta tunnel" aren't reused.